A vendor manager at a restaurant group sends out agreements for suppliers to sign online. The in-house lawyer he works with has a new plugin, and he asks which signing service it expects them to use.

It doesn't require a particular one. The Legal Productivity Plugin in Anthropic's knowledge-work-plugins repository refers to this kind of tool as `~~e-signature`, a placeholder for whatever electronic signing tool the user connects. The MCP server included for the category is DocuSign, and Adobe Sign is listed as another option. A team on DocuSign matches the included server, while a team on Adobe Sign connects an MCP server for it instead. Both are possible because the plugin describes its workflows in terms of categories rather than specific products, and any MCP server in the e-signature category works.